The environment key is the credential that a worker authenticates with in a Claude Managed Agents (beta) self-hosted sandbox. The worker is the program that executes tool calls on your machines. You operate the key, along with the worker hosts and their hardening. A cloud environment carries none of these duties, since you operate nothing there. On Claude Platform on AWS and Claude Models on Google Cloud (Anthropic managed), the worker uses the platform's credentials instead of an environment key.